**Why don't I see any effort levels when I set up my Claude Code cloud scheduled task?**

Check what the model selector in the prompt input is set to. Its **Default** option offers no effort levels, so select a specific model. If that model offers effort levels, **Effort** in the same selector shows the current one for a Claude Code task, and you change it by selecting another level. A model that offers none gives you no levels to choose from. The model you select there is the one Claude uses on every run of the task. Cloud scheduled tasks in Claude Code are a research preview.